Suppose you ask an agent on self-hosted Claude Managed Agents to list some files. It answers your earlier questions, issues a `bash` call, and then nothing more happens and nothing is reported as failed. Start by checking whether any process is polling the session's environment to execute that call. The process that does this job is called a worker. The waiting session resumes as soon as a worker runs the pending call.